App Credentials → Development is the place in a Zoom app's settings that holds three values for a Team Chat app: the Client ID, the Client Secret and the Account ID. The Client Secret is shown after clicking "View". These locations are given in step 4, Get Credentials, of the Environment Setup guide that belongs to the Zoom plugin's team-chat skill in Anthropic's knowledge-work-plugins repository.